A client first written for Claude Opus 4.1 may still send opt-in headers collected over several model generations, and a migration to Claude Fable 5.2 clears them out. From its own era it sheds `output-128k-2025-02-19` and `token-efficient-tools-2025-02-19`. Since it also counts as Claude Opus 4.5 or earlier, `interleaved-thinking-2025-05-14` and `effort-2025-11-24` go as well. The step for Claude Opus 4.7 or earlier removes any context-window beta header. By contrast, a client on Claude Opus 4.6 or 4.7 has just the context-window beta header on its removal list.